Zero data retention eligibility on Claude Platform extends to automatic, server-side summarization of long conversations, although Covered Models are subject to restrictions. The summaries are returned and round-tripped statelessly through the API response. The feature in question is threshold compaction, which summarizes older context once input tokens reach a trigger. It is still a beta, and only select models support it.